# Operator FAQ: running the Claude apps gateway in production

These answers concern the Claude apps gateway and its configuration file, `gateway.yaml`.

**Our ingress terminates TLS. Does the gateway need a certificate?**
No. Leave the `tls` block out of `listen` in that setup. The block, with its `cert` and `key` paths, is for a gateway that terminates TLS itself. Put your proxy's source ranges in `trusted_proxies`, alongside `host`, `port` and `public_url`.

```yaml
listen:
  host: 0.0.0.0
  port: 8080
  public_url: https://claude-gateway.internal.example.com
  trusted_proxies:
    - <your-proxy-source-ranges>
```

**Can the gateway stay ready while PostgreSQL fails over?**
Set `readiness_grace_seconds` in the `store` block, which keeps the gateway passing its readiness check through a database failover. It is optional, as are `max_connections` and `connect_timeout_seconds`.

```yaml
store:
  postgres_url: ${GATEWAY_POSTGRES_URL}
  max_connections: 5
  connect_timeout_seconds: 5
  readiness_grace_seconds: 300
```

**Our log pipeline parses JSON. How do we get structured logs?**
Export `CLAUDE_GATEWAY_LOG_FORMAT=json` in the gateway's environment. Operational log lines are then written as JSON objects that hold the severity, the time, and the message.

**How does OTLP telemetry reach our collector?**
List the collector under `telemetry.forward_to`. Each entry gives a `url`, for instance `https://otel.internal.example.com:4318`, and `headers`, for instance `Authorization: Bearer ${OTEL_TOKEN}`. The `${VAR}` form can be expanded inside a longer string like that header value. If the collector is unreachable, the export is dropped and the gateway logs a warning, because it neither buffers nor retries telemetry.